**Q: I logged in with gcloud for Claude Models on Google Cloud (Anthropic managed), but Claude Code seems to use some other identity. What did I miss?**

Check whether `GOOGLE_APPLICATION_CREDENTIALS` is set. As long as that variable has a value, Claude Code reads the file it points to and disregards the credentials saved by your gcloud login. Unset it when you want to authenticate with a Google account.

To create Application Default Credentials for a Google account, run this in your shell:

```bash
gcloud auth application-default login
```

When prompted, sign in with the Google account that holds the `roles/claude.user` IAM role on your project.